A **Tunnel token** appears on a research preview MCP tunnel's page in claude.ai when the organization doesn't have access to MCP tunnels. It takes the place of a banner or **Beta token**. After a leak, what you can do with it selects the response:

- If you can show its value, follow the steps for "This is a beta tunnel," which archive the tunnel permanently.
- If you can only rotate it, follow the steps for a **Beta token**.